**Window space isn't my problem; cache hit rate is. Which thinking setting should I send?**

Keep every thinking block. In Claude API context editing, a beta enabled by `context-management-2025-06-27`, the `clear_thinking_20251015` strategy accepts `"keep": "all"`, which retains all thinking from earlier turns and maximizes prompt cache hits. Clearing thinking invalidates the cache at the point of clearing, while keeping it preserves the cache and reduces input token costs. The tradeoff is that the retained blocks continue to take up context. In the Python SDK:

```python
client = anthropic.Anthropic()

response = client.beta.messages.create(
    model="claude-opus-5-6",
    max_tokens=16000,
    messages=[{"role": "user", "content": "Review this design with me"}],
    betas=["context-management-2025-06-27"],
    context_management={
        "edits": [{"type": "clear_thinking_20251015", "keep": "all"}]
    },
)
```